Purple gradients on white or dark backgrounds, overused fonts (Arial, Inter, Roboto, system fonts), predictable layouts and component patterns, and cookie-cutter design add up to the look users label "AI slop". Two sentences of prompt can address it: one bans those habits, and the other requests unique fonts, cohesive colors and themes, and animations for effects and micro-interactions. Wrapped in `<frontend_aesthetics>` tags, that short block works well on Claude Opus 4.8. Previous models needed more frontend prompting, and Anthropic's recommendation for them was the longer snippet in the frontend-design skill.